A community theater volunteer needs a poster for the spring production and would like a finished image file she can print or share, not a paragraph of layout advice. She wonders whether Claude has any ready-made instructions for this kind of work.

Anthropic's GitHub repository anthropics/skills has them in the canvas-design skill, found at `skills/canvas-design/SKILL.md`. Skills are folders of instructions, scripts, and resources that Claude loads dynamically to improve performance on specialized tasks. This one is for creating beautiful visual art in .png and .pdf documents using design philosophy. Its description states when it applies: "You should use this skill when the user asks to create a poster, piece of art, design, or other static piece." A theater poster is the first case on that list, and the finished artwork would be a .png or .pdf file.